For Jira work in Claude Code, a user might type "What are my open Jira issues?" or "Draft a Jira issue from this PR and link it to the epic". A Confluence lookup reads "Find the Confluence page related to this feature", and a Bitbucket request reads "Create a Bitbucket PR for my current branch". A weekly recap is "Summarize the work I did this week". All five are sample prompts suggested for the Atlassian Teamwork Graph CLI plugin, once it is installed and authenticated.